**Worked Example: From Request to Haiku with Claude API Streaming in C#**

Suppose a console program built on the Claude API C# SDK needs a haiku from `claude-opus-5-6`, shown while it is being generated and also retained as a complete `Message`. The steps assume an existing `client`.

**Step 1: import the namespaces.** The program brings in `Anthropic`, `Anthropic.Helpers` and `Anthropic.Models.Messages`.

```csharp
using Anthropic;
using Anthropic.Helpers;
using Anthropic.Models.Messages;
```

**Step 2: describe the request.** A `MessageCreateParams` object carries the model name, a `MaxTokens` value and a single `UserMessageParam` with the prompt.

```csharp
var parameters = new MessageCreateParams
{
    Model = "claude-opus-5-6",
    MaxTokens = 64000,
    Messages = [new UserMessageParam { Content = "Write a haiku" }]
};
```

**Step 3: open the stream and read it.** Passing the parameters to `client.Messages.CreateStreaming` yields `RawMessageStreamEvent` items, which `await foreach` visits in turn. Chaining `CollectAsync` hands each one to a `MessageContentAggregator`, the helper that later supplies the finished message.

```csharp
var aggregator = new MessageContentAggregator();
await foreach (RawMessageStreamEvent streamEvent in client.Messages.CreateStreaming(parameters).CollectAsync(aggregator))
{
    if (streamEvent.TryPickContentBlockDelta(out var delta) &&
        delta.Delta.TryPickText(out var text))
    {
        Console.Write(text.Text);
    }
}
```

**Step 4: take the result.** Once the loop exits, the aggregator returns the whole reply.

```csharp
Message message = aggregator.Message();
```

**Extending the loop.** A later version might react to the message's stop event. The method for that check is `TryPickStop`, since `RawMessageStreamEvent` offers nothing called `TryPickMessageStop`.